Loading data from your own API inside an MCP app widget cannot be done with `fetch()`: the call fails because the widget's iframe blocks cross-origin requests. The `build-mcp-app` skill in Anthropic's `mcp-server-dev` plugin advises sending the request through the MCP server instead. The `App` class from `@modelcontextprotocol/ext-apps` offers a method for this, taking a tool `name` and `arguments`, called `app.callServerTool()`.

```js
const result = await app.callServerTool({
  name: "fetch_order_details",
  arguments: { orderId: "1234" },
});
```